`webinar.registration_created` is triggered when someone registers for a webinar, according to the WebSockets event reference of the Zoom plugin for Claude. Its payload object holds the webinar's `id` and `uuid`, along with a `registrant` object that has `id`, `email`, `first_name`, `last_name` and `join_url`.

```json
"object": {
  "id": 9876543210,
  "uuid": "webinar-uuid-here",
  "registrant": {
    "id": "registrant123",
    "email": "attendee@example.com",
    "first_name": "Attendee",
    "last_name": "User",
    "join_url": "https://zoom.us/w/..."
  }
}
```